The workspace ID for Claude Models on Google Cloud (Anthropic managed) can reach a Go program from the environment or from code. In the environment, the Anthropic Go SDK uses the variable exported below. In code, the ID goes in the `WorkspaceID` field of a `googlecloud.ClientConfig`. That config is what `googlecloud.NewClient(ctx, cfg)`, from `github.com/anthropics/anthropic-sdk-go/v2/googlecloud`, receives when it builds the client. This client is in beta.

```bash
export ANTHROPIC_GOOGLE_CLOUD_WORKSPACE_ID="your-workspace-id"
```